`max` effort carries a much higher cost than the level beneath it in Anthropic's example. On Claude Opus 5.5, it spent about 5–10 times the output tokens of `xhigh` for the same prompt. Effort is the Claude API setting for tokens spent on a response, passed in Python like this:

```python
output_config={"effort": "max"}
```

Developers should use `max` only where they have measured a gain. The ratio comes from one prompt, and only certain models support the level.